Three products, claude.ai, Cowork, and Claude Code, fall within the reach of the prompt check that Anthropic announced on August 5, 2026. Whichever of the three a governed prompt comes from, it is held until the organization's AI security server allows or denies it. This coverage belongs to inference hooks, offered in beta to Enterprise organizations.